Rolling Claude out to a Slack workspace doesn't involve configuring anything for each employee. From the moment of launch, members of any channel Claude has joined can start using it, subject to any restriction an Owner places on who can use Claude. A single setup serves everyone, and only an Owner in a Team or Enterprise Claude organization is able to complete it. That one-time Claude Tag setup lives at `claude.ai/admin-settings/claude-tag`.